**Which C# Google Cloud release added API version 2026-10-21**

Support for API version 2026-10-21 reached the Google Cloud package of Anthropic's C# SDK on 2026-10-21, the day that also names the API version. The addition was flagged as a breaking change, which matters to developers upgrading a C# project from an earlier release such as 0.2.0 or 0.3.0. The release that carried it was version 1.0.0 of Anthropic.GoogleCloud, a package kept in the repository anthropics/anthropic-sdk-csharp.